When an application gives Claude tools, something has to hold each tool's definition and something has to run the tool. In a hand-built integration, the developer's server carries both burdens. They can instead be handed to dedicated servers that specialize in this work, sparing the developer from writing each function. Those are MCP Servers, and this shift of responsibility is how the Model Context Protocol (MCP) works.